**Two recipes with the same first step: starting and rejoining a Managed Agents session in Ruby**

Everything in these recipes comes from `client.beta.sessions.events`, the Ruby SDK's beta namespace for Claude Managed Agents session events. The ingredients are three methods, all of which accept the session ID:

- `stream_events` returns the live SSE (server-sent events) stream.
- `list` returns earlier events, which `auto_paging_each` walks page by page.
- `send_` delivers events from the client to the session.

**Recipe A: run a new turn.** Open the stream, post the user message, and then iterate.

```ruby
stream = client.beta.sessions.events.stream_events(session.id)

client.beta.sessions.events.send_(
  session.id,
  events: [{type: "user.message", content: [{type: "text", text: "Summarize the repo README"}]}]
)

stream.each do |event|
  # handle the event
end
```

Sending first would risk missing events, since anything that occurs before the stream opens is not delivered on it.

**Recipe B: rejoin in the middle of a run.** Open the stream, read the history, and then iterate.

```ruby
stream = client.beta.sessions.events.stream_events(session.id)

client.beta.sessions.events.list(session.id).auto_paging_each do |past|
  # record the past event
end

stream.each do |event|
  # skip events already recorded, handle the rest
end
```

While the history is being paged, the open stream buffers whatever the session emits. The `stream.each` call starts only when the listing is complete.

**How they compare.** The first and last steps match: `stream_events` begins both recipes and `stream.each` ends them. Only the middle differs. A new turn puts `send_` there because it has something to say, and a reconnect puts `list` there because it has something to catch up on. In both cases the stream is already open when the middle step runs.